**Our teardown script deletes sessions, environments and vaults without trouble. Would Claude Admin let it delete agents too? We use Claude Models on Google Cloud (Anthropic managed).**

No role will, because an agent can be archived but not deleted. Google Cloud IAM defines five agent permissions: `agents.create`, `agents.get`, `agents.list`, `agents.update` and `agents.archive`. There is no delete permission for `roles/claude.admin` to include. Have the script archive agents instead:

```
POST /v1/agents/{agent_id}/archive
```

That route needs `agents.archive`, which `roles/claude.user` (Claude User) holds as well as Claude Admin, so no upgrade is necessary. Your other resources differ: sessions, environments and vaults each have both an `archive` permission and a `delete` permission, such as `vaults.archive` and `vaults.delete`.